# Spot checks that give one glossary two answers

To save compute, a translation agency's screening service inspects one upload in ten at random and waves the rest through. A translator's glossary is refused at noon and accepted a minute later. The developer next considers skipping inspection for files that merely overwrite a stored one.

Both shortcuts conflict with how Inference hooks work (Claude Enterprise organizations only; file checks are in beta). Anthropic sends the AI security server a file frame describing the upload, and each verdict should rest only on what that frame holds, so the same file gets the same answer. Random sampling breaks that.

Overwrites can't be singled out either, because nothing in the frame tells a replacement from a new upload. On a replacement, `file_name` is the stored file's name, while the rest of the `file` object describes the incoming file.